Tomás, a developer at a publishing house, needs a new automation built, tested, and released. Some of his team's spaces are synced to a git repository, and he wants to know what happens at release time in those.

The Tines 3B connector for Claude covers the whole sequence. Working in his 3B tenant, Claude can create a workflow, author and edit its steps, run code in a sandbox to test them, checkpoint the changes, and publish live. The last step has a condition. In git-synced spaces, changes publish as a pull request to the connected repo instead of going live directly. So when Tomás asks Claude to publish a workflow in one of those spaces, the outcome is a pull request in the connected repository. In a space that isn't git-synced, the workflow is published live.